**I'm new to mods and curious how the /diff panel gets on screen in Claude Code. What interface functions does that plugin actually use?**

A mod is a Claude Code plugin whose hooks receive an engine object named `$`, and the `diff` mod works with the interface through seven calls on it: `ui.open`, `ui.close`, `ui.focus`, `ui.invalidate`, `ui.log`, `ui.resolve` and `ui.status`. It also calls `command.register`; the mod registers the `/diff` command in its `session.start` hook. Keep these calls apart from the events that the mod hooks, such as `ui.render` of `Pane`, where it draws the pane. Two names, `ui.close` and `ui.focus`, appear in both roles: as calls on `$` and as hooked events.